# How to review a live deal pipeline with the Investment Banking plugin's `/deal-tracker` command

Anthropic's anthropics/financial-services GitHub repository includes an Investment Banking plugin, a set of productivity tools for equity research, valuation, presentations and deal materials. One of its commands, `/deal-tracker`, is meant for keeping watch over deals that are currently in progress.

**1. Install the plugin.** Start Claude with the plugin's directory:

```bash
claude --plugin-dir /path/to/investment-banking
```

The plugin's README gives a second route, which is to copy the plugin into your project's `.claude-plugin/` directory.

**2. Run the command.** Type it on its own:

```
/deal-tracker
```

The README lists `/deal-tracker` without a bracketed argument, and the command file sets `argument-hint` to an empty string. This differs from a command such as `/merger-model [deal]`, which is listed with a deal after it.

**3. Know what the command asks for.** The command's stated purpose is to "Track and review live deal pipeline". It tells Claude to load a skill that shares its name, `deal-tracker`, and to use that skill for three jobs across the live deals:

- reviewing the status of the deals,
- updating their milestones,
- managing their action items.

The README sums up the same command as "Track live deals, milestones, and action items". Deal tracking is also named there under the plugin's Transaction Support feature, together with merger models and data packs.